In Anthropic's Marketing plugin, the email-sequence skill sets expected benchmarks for re-engagement and win-back email sequences. Re-engagement sequences get a 15-25% open rate, a 2-5% click-through rate, a 3-8% conversion rate and a 1-2% unsubscribe rate. Win-back sequences get a 15-20% open rate, a 2-4% click-through rate, a 1-3% conversion rate and a 1-3% unsubscribe rate. The figures help the user set targets, and Claude is instructed to adjust them for industry and audience if the user has given that context.